**Safety assessment committee (FDA draft guidance definition)**

A safety assessment committee is, in the words of page 4 of the FDA Draft Guidance for Industry "Safety Assessment for IND Safety Reporting," "A group of individuals chosen by the sponsor to review safety information in a development program (i.e., across trials, INDs, and other sources) for IND safety reporting purposes." IND stands for Investigational New Drug application. This definition is quoted in a footnote of the Phase 2 and 3 clinical trial protocol template that ships with the clinical-trial-protocol skill in Anthropic's anthropics/healthcare GitHub repository, in the file `FDA-Clinical-Protocol-Template.md`.